**I'm nervous about letting Claude in Chrome tidy my Drive or inbox. From what I understand, in Anthropic's examples I get a say before things change. True?**

That matches how Anthropic describes several example uses of Claude in Chrome. In Google Drive, Claude sorts files, creates a folder structure, moves files and flags duplicates and old files for review, and you approve the changes. For sales calls, it matches calendar attendees to Salesforce contacts and drafts an activity log for each call; you add notes and approve before anything gets created. For the inbox, it identifies marketing emails, newsletters and automated notifications and presents them as a list you review before deleting in bulk.